**We installed Company Portal on our Macs, yet Claude Desktop on 3P can't use brokered Entra sign-in. What else does a Mac need?**

Intune Company Portal provides the identity broker on macOS, but installing it is one of three requirements for each device:

* Intune Company Portal is installed.
* Your MDM has deployed an Extensible SSO configuration profile of type Redirect that points at the Microsoft Enterprise SSO plug-in.
* The Mac is enrolled in an MDM and registered in Entra ID.

Check the profile in particular, since the broker is unavailable without it. If a Conditional Access policy requires a compliant device, the Mac must additionally be marked compliant in Intune as that policy requires.